**Telling Claude Code what a pinned model supports**

A value like `effort,thinking` declares the capabilities of a model that has been pinned to a Claude Code alias. The capabilities are listed with commas between them, and the list goes in the variable for that model's family. Haiku uses `ANTHROPIC_DEFAULT_HAIKU_MODEL_SUPPORTED_CAPABILITIES`, Sonnet uses `ANTHROPIC_DEFAULT_SONNET_MODEL_SUPPORTED_CAPABILITIES`, Opus uses `ANTHROPIC_DEFAULT_OPUS_MODEL_SUPPORTED_CAPABILITIES`, and Fable uses `ANTHROPIC_DEFAULT_FABLE_MODEL_SUPPORTED_CAPABILITIES`. This `settings.json` pins the `fable` alias to a placeholder ID and lists two capabilities.

```json
{
  "env": {
    "ANTHROPIC_DEFAULT_FABLE_MODEL": "your-fable-model-id",
    "ANTHROPIC_DEFAULT_FABLE_MODEL_SUPPORTED_CAPABILITIES": "effort,thinking"
  }
}
```